`tunnel-setup` is the Kubernetes Secret that holds the setup token on a Helm install of a Claude Enterprise MCP tunnel. At the end of a switch to a certificate authority (CA) that setup added, delete it if it exists:

```bash
kubectl -n mcp-tunnel delete secret tunnel-setup --ignore-not-found
```

On both Helm and Docker Compose, an Owner also revokes each setup token obtained for the install under **Setup tokens**, skipping any that is already revoked. Research preview tunnels need release 3.0.0 or later.